`processClaim` is the Java method that handles a claim in the illustrative C-to-Java migration of Anthropic's Code Modernization Playbook. Its first three calls preserve the business steps of the original C program: validating the claim, calculating the payout and updating the status. Two modern elements follow, namely publishing a claim event and saving the claim through a repository.

```java
    public ClaimRecord processClaim(ClaimRecord claim) {
// Preserved business logic with enhanced error handling

    validateClaim(claim);
    calculatePayout(claim);
    updateClaimStatus(claim);

// Modern additions: async processing, event publishing
    publishClaimEvent(claim);
    return claimRepository.save(claim);
  }
```